Claude's display language list on web and desktop treats Spanish and Portuguese differently. Spanish appears twice, once as Spanish (Latin America) and once as Spanish (Spain), so a user chooses between two regional versions. Portuguese appears a single time, under the name Portuguese (Brazilian), among the 11 interface options.